**What's different about redeeming fallback credit when the refused request was in a message thread? My first retry timed out and I'm unsure what state I'm in.**

The token may already be spent. With message threads on the Claude API, a refused request returns a single-use token for fallback credit (beta), and a failure such as a timeout can use it up without saying so. A later attempt with a token that can't be used gets a 400 error or the reason `expired`.

The retry's shape is also restricted. It has to be a request that creates a thread or uses none, because a continue request can't redeem a token. Send the whole conversation in it, together with the `system` and `tools` that were in effect.